When an iOS app using the Zoom Meeting SDK gets a 401 or a signature error, the places to look are the backend signature claims, time skew, and a possible app credentials mismatch. The entry reads "401/signature errors -> backend signature claims/time skew/app credentials mismatch." It belongs to the fast decision tree of the Meeting SDK iOS 5-Minute Preflight Runbook, which the partner-built Zoom plugin for Claude offers for use before deep debugging.